**Planning a cron job that renews the OAuth access token in my Claude Managed Agents vault before it expires. How often should it run?**

You can drop that job. For OAuth credentials kept in a Managed Agents vault, Anthropic refreshes the tokens automatically, using the refresh token stored with the credential.

Your part is the setup. A vault is where Managed Agents keeps credentials, including those for MCP servers. Create the credential there with `client.beta.vaults.credentials.create`, make sure the refresh token is stored, and attach the vault to each session through `vault_ids`. The agent's `mcp_servers` array stays free of tokens, since its entries hold only `{type, name, url}`.